**For Bedrock base URL with Mantle, I typed `https://bedrock-mantle.us-east-1.api.aws`. Just the host is enough, yes?**

Not quite; the path is missing. When you set **Bedrock base URL** for the Amazon Bedrock Mantle provider in Claude Desktop on 3P (third-party inference), the value must be the full SDK base URL, including the `/anthropic` path:

```
https://bedrock-mantle.us-east-1.api.aws/anthropic
```

What you enter replaces the default endpoint, `bedrock-mantle.<region>.api.aws/anthropic`, so the path has to be part of your value. The field is optional, and leaving it blank keeps that default endpoint.